**Surely Claude Tag is off until something enables it, so I can skip `enabled` in Terraform for a channel that should stay quiet?**

The default runs the other way. When no settings level sets `enabled`, Claude is on. To keep Claude silent in a Slack channel or workspace that Terraform manages, say so in the resource:

```hcl
settings = {
  enabled = false
}
```

Without that line, an apply clears a stored `false`, and Claude turns on unless the inherited value happens to be `false` as well. The snippet shows only `enabled`; add `instructions`, `model`, `environment_id` and `guest_policy` if you want those kept, because Terraform clears them too when they're omitted. This applies to the beta Claude Tag resources, which work only for Claude Enterprise organizations.